Setup questionnaires that arrive as a wall of text make a busy trademark paralegal lose track of which parts he has answered. He wonders whether configuring Anthropic's ip-legal plugin, from the claude-for-legal repository, will be the same. Its cold-start-interview skill, which interviews the user to build a practice profile, caps each turn at 2-3 questions, and it defines those as answerable prompts with subparts counted. A single question carrying 5 subparts therefore counts as 5 questions and breaks the limit. The skill gives Claude a practical test: can the user answer without scrolling? If the questions do not fit on one screen, there are too many. Where possible, the skill prefers structured tap-through questions, because they require neither scrolling nor typing.